**The `page` query parameter on directory endpoints**

`page` selects the next batch of results on Claude Compliance API directory endpoints such as List organizations and List organization users. Its value is the `next_page` token from the previous response, sent back unchanged whenever `has_more` is `true`.

```bash
curl --fail-with-body -sS -G \
  "https://api.anthropic.com/v1/compliance/organizations/91012d09-e48b-438e-a489-1bebfd8fa6f9/users" \
  -H "x-api-key: $ANTHROPIC_COMPLIANCE_ACCESS_KEY" \
  -H "anthropic-version: 2026-10-21" \
  --data-urlencode "page=page_8aW5kZXgicG9zaXRpb25fdG9rZW5fOTE0"
```

The Activity Feed paginates differently, with `before_id` and `after_id` cursors.